**Q: Does the claude-for-legal C&D triage only pick apart the other side's letter, or does it look at us too?**

It looks at you too. Step 3 of receive mode in the ip-legal plugin's cease-desist skill, in Anthropic's claude-for-legal repository, assesses the recipient's own exposure through four questions.

The first is whether you are actually infringing, taken as an honest look at what the record shows. The second is whether you could stop easily, weighing the cost of compliance against the cost of a fight. The third is whether the sender is a troll or a real claimant, such as a repeat plaintiff or one running a recent campaign on comparable use, with public dockets checked if time permits. The fourth concerns stakes beyond the dispute: brand equity, customer relationships and precedent for similar inbound letters.